An online-course platform pays discounted rates for Claude and also has credits on its account. Its developer is wiring cost data into the bookkeeping system and isn't sure which returned number belongs in which column.

Rows from `GET /v1/organizations/analytics/cost`, part of the beta Usage and Cost Analytics API, each hold a `cost` object with four fields. `amount` is the cost after discounts and before any credits are applied. `list_amount` is the cost at list prices. `currency` is always `"USD"`. `requests` is the request count, and it is `null` when the query groups by `cost_type` or `token_type`.

So `amount` reflects the discount but not the credits. In a row with `"amount": "41280.000000"` and `"list_amount": "51600.000000"`, both decimal strings in cents, the discounted cost is $412.80 against a list cost of $516.00.